A data engineer's nightly cleanup job, written in Python, crashed at some point before dawn. She wants the alert to record the numeric code and has been cutting it out of the message text with string splitting.

The job uses the Python Claude Agent SDK, which raises a `ProcessError` when the Claude Code process exits with a nonzero code. The message states the code twice, as in `Command failed with exit code 1 (exit code: 1)`. Parsing it is unnecessary, because the exception's `exit_code` attribute carries the code:

```python
try:
    ...  # code that runs the agent
except ProcessError as error:
    print(error.exit_code)
```

A bare `ProcessError` means that the Claude Code CLI exited without reporting an error result. When it did report one, the SDK (0.2.140 or later) raises `ResultError`, a subclass that this clause also catches.